**`tunnel_domain` strips, `routes` matches**

`tunnel_domain` is mandatory in `config/mcp-proxy.yaml`, the proxy config for MCP tunnels on Claude Platform (research preview). The proxy removes that suffix from each incoming hostname, and the subdomain that remains is used as a key into `routes`. The `routes` value is a flat map from subdomain to upstream URL and must not be written as a list.

```yaml
tunnel_domain: abcd1234.tunnel.anthropic.com
routes:
  echo: http://hello-mcp:9000
```

With this config, the hostname `echo.abcd1234.tunnel.anthropic.com` reduces to the key `echo`.